**Where do I catch broken tool JSON with the streaming tool runner?**

*I put a try/except inside my tool function in case Claude sends arguments that can't be parsed. I'm on the Anthropic Python SDK's tool runner with `stream=True`. Is that the right spot?*

No, that handler will never see the problem. The beta tool runner, `client.beta.messages.tool_runner(...)`, never calls your function on unparseable input. A `ValueError` surfaces instead while you iterate the per-turn stream, so the `try` belongs around the `for ... in runner` loop:

```python
try:
    for stream in runner:
        for event in stream:
            print(event.type)
except ValueError:
    ...  # start a new runner from a mirrored history
```

To recover, build a new runner from a message history that you kept while iterating.